**Field-by-field pricing of Claude `usage` data**

Field-by-field pricing assigns a rate to each token count in the `usage` data of an eval run for a Claude app. Base input and output tokens take the model's listed rates. Cache writes cost 1.25× the input price. Cache reads have a rate that differs by model, so the figure for the model under test has to be looked up. First-party Claude API prices may not apply when the app runs on Bedrock, Vertex or another provider; such an app is priced from that provider's rate card.